`CreateInference` is the IAM action on Claude Platform on AWS that authorizes `POST /v1/messages`. The other inference action, `CountTokens`, authorizes `POST /v1/messages/count_tokens`. Two further actions cover models: `GetModel` permits `GET /v1/models/{id}`, and `ListModels` permits `GET /v1/models`. All four belong to the `aws-external-anthropic` namespace, and each maps to a single route.